**What exactly gets counted toward the spend cap a customer puts on my app, and at which prices?**

Token costs and web search fees, both at list prices. This is how caps work in Linked billing, the Claude Platform OAuth beta feature in which a customer's Claude organization pays for your app's usage and can limit it with a monthly cap. The count is taken before any negotiated discount, so it can differ from the customer's bill. A customer with a discount can reach the cap first: with a $300 cap, refusals begin once list-price usage reaches $300, even though the discounted amount on their bill is still lower.